**Q: Do I really have to write a JSON file just to test one MCP server in the Inspector?**

No file is needed. The MCP Inspector accepts an ad-hoc target, which is a single server named directly on the command line. For a stdio server, give the command that starts it as positional arguments. For a remote server, supply its URL along with the transport:

```bash
# stdio server, positional command
mcp-inspector node build/index.js

# remote server by URL
mcp-inspector --server-url https://api.example.com/mcp --transport http
```

An ad-hoc target takes the place of a file, so it doesn't combine with `--catalog` (the writable server list) or `--config` (a read-only config file).